**Our recruiting team keeps its data in Gem, and I just started using Claude. Is there a way to get the two working together?**

Yes. Gem has a plugin listing in the Claude marketplace on claude.com, at claude.com/marketplace/plugins/gem. Its tagline reads "Access, analyze, and manage your Gem data in Claude," and the data in question is recruiting data. The listing describes the purpose as connecting Gem with Claude "to bring your recruiting data to where you work." An "Add to Claude" link appears on the page. The connection is called the Gem MCP, and it comes with a named set of tools, including `get_application`, `query_metrics` and `save_project`.